**Q: I'm new to all this and want to know what I'd actually get before adding it. Which tools come with the React Spectrum (S2) plugin in the Claude marketplace, and how many are there?**

There are six. The claude.com listing for React Spectrum (S2), the plugin for building apps with Adobe's React Spectrum component library, names these tools:

- `list_s2_pages`
- `get_s2_page_info`
- `get_s2_page`
- `search_s2_icons`
- `search_s2_illustrations`
- `get_style_macro_property_values`

The listing describes the set as tools for browsing the React Spectrum (S2) documentation. That includes listing and reading pages, searching for available icons and illustrations, and looking up available styling token values. The documentation content that the plugin uses is available at https://react-spectrum.adobe.com.